Two years of feature work have left a farm-equipment dealer's quoting tool with an older Claude Opus model named in a dozen files. The sole maintainer planned to spend an afternoon searching the repository and editing each call by hand. The tool calls Claude Platform on AWS, the Anthropic-operated service accessed through an AWS account.

Claude Code can do this migration. Its `/claude-api` command takes a plain-language instruction and migrates a project's code to a newer model. The maintainer enters this in Claude Code:

```text
/claude-api migrate this project to the latest Claude Opus model
```

Model IDs on Claude Platform on AWS match the first-party Claude API, so Claude Opus 5.6 appears in code as `claude-opus-5-6`, without a prefix or ARN. If the organization has a Zero Data Retention (ZDR) arrangement, the maintainer should check that it applies to Claude Opus 5.6 before calling that model.